# Tracing one GitHub Actions identity token through three job designs

A team keeps its Workload Identity Federation (WIF) configuration in infrastructure as code and provisions it from CI through the Claude Admin API. One trusted workflow holds `org:admin` through a rule created in the Claude Console, and it manages the federation issuers and all workspace-scoped rules. The job has one identity token, which carries a `jti` claim as GitHub Actions tokens do.

## Design 1: two `ant` commands, configured by variables

```bash
export ANTHROPIC_FEDERATION_RULE_ID=fdrl_...
export ANTHROPIC_ORGANIZATION_ID=00000000-0000-0000-0000-000000000000
export ANTHROPIC_SERVICE_ACCOUNT_ID=svac_...
export ANTHROPIC_IDENTITY_TOKEN_FILE=/path/to/jwt  # or ANTHROPIC_IDENTITY_TOKEN
unset ANTHROPIC_API_KEY ANTHROPIC_AUTH_TOKEN
```

The `unset` line matters because either variable would take precedence over federation. The first command exchanges the identity token. The second command exchanges it again and is rejected, since by default Anthropic accepts a token with a `jti` claim only once. Moving the settings to `--federation-rule`, `--organization-id`, `--service-account-id` and `--identity-token-file` changes nothing, because flags also cause one exchange per command.

## Design 2: two `ant` commands, configured by a federation profile

The first command exchanges the token, and the profile caches the resulting access token between commands. This is the design to use whenever a workload runs `ant` more than once.

## Design 3: curl

No client performs the exchange here. The job trades the JWT for a short-lived `org:admin` bearer token on its own, using the same token exchange as any other federated workload. Its Admin API requests then carry that token in the `authorization: Bearer` header.